Claude Sonnet 5.6 keeps the price of Claude Sonnet 5.5, the model it succeeds: $2 input and $10 output per million tokens, with cache reads at $0.10 per million tokens. It is the current Sonnet, with 1M context and 128K max output. Two thinking behaviors differ from its predecessor on the Claude API. Thinking can't be turned off, so the `between_tools` thinking type returns a 400. Default effort is `medium`, down from `high`.